"Why am I being asked for a second step on a browser where I turned that prompt down?" A Claude Enterprise member may ask this at their first sign-in after the organization signed them out. The cause is the Admin API's beta request `POST /v1/organizations/users/{user_id}/sign_out`, which wipes the list of browsers on which the person opted to skip Claude's two-step verification. Administrators should note that this step isn't something a 200 from the request verifies.